Sana builds a weekly "what changed" report for the IT director of a university department. For each toggle she wants a before column and an after column, and she has been inferring both from screenshots of admin pages.

For the organization's Cowork Agent setting, the Claude API's compliance activities feed (`GET /v1/compliance/activities`) can supply both columns. The activity `org_cowork_agent_enabled` (object `OrgCoworkAgentEnabled`) records that the Cowork Agent was enabled, and `org_cowork_agent_disabled` (object `OrgCoworkAgentDisabled`) records that it was disabled. Each carries `previous_value` and `current_value` fields.

```
GET /v1/compliance/activities?activity_types[]=org_cowork_agent_enabled&activity_types[]=org_cowork_agent_disabled
```

Both value fields are optional and may be a boolean or null, so Sana's report needs a fallback for blank cells. The `type` still tells her the direction of the change when the values are missing.